Nadia maintains two client websites and wants a weekly audit of each one. In Claude Code Desktop she has already named the first job "Weekly Audit", and she is about to type "weekly audit" for the second, assuming the different capitals are enough to tell them apart.

They are not. When a scheduled task is created in Claude Code Desktop, the app converts the text in the **Name** field to lowercase kebab-case, meaning lowercase words joined by hyphens. Desktop uses the result as the task's folder name on disk, so the name must be unique across all of her tasks. Both of Nadia's names would become `weekly-audit`.

She adds the client to each name instead. "Bakery weekly audit" and "Florist weekly audit" convert to `bakery-weekly-audit` and `florist-weekly-audit`, which are distinct folder names.